**Q: How do I run a specific Skill in Outlook? And why is my list different from the one in Excel?**

Type `/` in the Claude sidebar. A list of the Skills (reusable task recipes) available for the app you're in appears, and you select the one you want. This works the same way in all Claude for M365 add-ins: Excel, PowerPoint, Word, and Outlook.

The lists can differ because Skills that aren't relevant to the current app are excluded.

Connection mode also matters. Skills enabled in your Claude settings are available when you sign in directly with your Claude account. Through a third-party platform such as Microsoft Foundry or an LLM gateway, they aren't, though built-in, admin-provided, and uploaded skills are.